A business owner who asked for a contract does not want a legal memo back. They want to know if they can sign, where the catch lies, and which steps fall to them. Turning a finished contract review into that short answer is the job of the stakeholder-summary skill, part of the commercial-legal plugin in Anthropic's claude-for-legal repository on GitHub. Its stated aim is a two-minute read answering "can I sign this and what do I need to know."